**Choosing a scope for `BetaFallbackState`**

Claude's client-side refusal fallback middleware (beta) retries refused messages on a list of fallback entries. A `BetaFallbackState` records the position of the entry that took over, and requests sharing the state begin at that entry. The Rust SDK and the `ant` CLI have no such middleware. In the other SDKs, pick a scope as follows.

| You want | Do this |
| --- | --- |
| A conversation to stay on the entry that took over | Create one state for each conversation |
| A larger group of requests to move together | Share one state across the whole group |
| Each request to try the requested model first | Pass no state |
| The position to outlive a process | Save the index, then set it on a new state |

**Passing no state** costs one logged warning in Python, TypeScript, C#, Java, PHP, and Ruby. Go stays silent, so a forgotten state gives no log signal there.

**Saving the index** is necessary because the state lives only in memory. The accessor varies by language:

| SDK | Accessor |
| --- | --- |
| Python, TypeScript, PHP, Ruby | `index` |
| C# | `Index` |
| Go | `Index()` and `SetIndex()` |
| Java | `index()` |

In Python, a restore looks like this, where `saved_index` is the value your application stored earlier:

```python
state = BetaFallbackState()
state.index = saved_index
with state:
    ...  # beta Create a Message calls go here
saved_index = state.index
```

**One caution applies to any shared or saved state.** The index is a position in the fallback list, and using the state with a shorter list raises an error. Two services that share saved indexes therefore need to watch for one list being shorter than the other.